**Tracing One String Through a Streamed Call in the Claude API C# SDK**

Between a prompt and the characters on a console lie a request object, a stream of events and two type checks. This trace follows that path in the Claude API C# SDK, with `client` as the SDK client.

```csharp
using Anthropic;
using Anthropic.Helpers;
using Anthropic.Models.Messages;

var parameters = new MessageCreateParams
{
    Model = "claude-opus-5-6",
    MaxTokens = 64000,
    Messages = [new UserMessageParam { Content = "Write a haiku" }]
};

var aggregator = new MessageContentAggregator();
await foreach (RawMessageStreamEvent streamEvent in client.Messages.CreateStreaming(parameters).CollectAsync(aggregator))
{
    if (streamEvent.TryPickContentBlockDelta(out var delta) &&
        delta.Delta.TryPickText(out var text))
    {
        Console.Write(text.Text);
    }
}
```

**Outbound.** The prompt starts as the `Content` of a `UserMessageParam`. That entry sits in the `Messages` list of a `MessageCreateParams`, next to the model `claude-opus-5-6` and a `MaxTokens` of 64000. The whole object is passed to `client.Messages.CreateStreaming(parameters)`.

**Inbound, first layer.** The reply comes back as a series of `RawMessageStreamEvent` items, and not all of them are the same kind. A TryPick method tests for one kind and delivers the picked event through an `out` variable. Here `TryPickContentBlockDelta` fills `delta` with a content block delta, an incremental piece of content.

**Inbound, second layer.** The variable `delta` is still an event rather than a string. Calling `delta.Delta.TryPickText(out var text)` picks its text part, and the `&&` ensures that this call runs only after the first pick succeeded.

**On screen.** The string itself is `text.Text`. Passing it to `Console.Write` inside the loop prints each piece as it arrives, while the `MessageContentAggregator` gathers the events for the final message.